# Code review: a Python executor for Claude's browser use tool

This draft executor runs calls from the browser use tool (`browser_toolset_20260801`, Messages API). The executor is application code that performs Claude's calls in a browser, and `browser` and `ask_human` are the application's own helpers.

```python
def run_turn(calls):
    ask_human(calls[0])
    for call in calls:
        if call["name"] == "navigate":
            url = call["input"]["url"]
            if url.startswith("http"):
                browser.goto(url)
        elif call["name"] == "get_page_text":
            text = browser.raw_html()
```

**Comment 1: confirmation runs only once.** One turn can carry several calls, so a purchase click in third position would run unreviewed. Move the check inside the loop so that it happens before each call. A human should approve consequential actions and anything needing affirmative consent: purchasing, modifying accounts, messaging, and accepting terms.

**Comment 2: `startswith` is the wrong test.** The scheme should be checked with a URL parser rather than a string prefix. This version also silently drops valid input. The handler has to accept `"back"`, `"forward"`, and `"reload"`, and treat a scheme-less URL as `https://`. After parsing, anything other than `http` or `https` (`javascript:`, `file:`, `data:`, `chrome:`, and so on) should get an error result. Nothing upstream covers this, because the API doesn't filter which URLs Claude opens.

**Comment 3: raw HTML leaks hidden text.** DOM source includes content that never renders, and that content would reach Claude. Build page reads from what the page actually renders, either the accessibility tree or the visible text.

**Comment 4: an optional improvement.** Any result other than a tab-management result may also include an `image` block. Attaching a screenshot taken after the action gives Claude the outcome without a separate `screenshot` call.